A front-end developer on Windows wants Claude Code to clear old bundles out of his project's `dist` folder before each build. He has seen wildcard deletes with `Remove-Item` denied outright and assumes that a wildcard through `cmd` will meet the same fate.

The `cmd` check for the PowerShell tool, available in Claude Code v2.1.283 or later, works differently. It counts a trailing wildcard as the folder it empties, then asks whether that folder is a system path, such as a drive root:

```powershell
cmd /c del /q C:\*
cmd /c del /q dist\*
```

The first line empties `C:\`, so by default Claude Code denies it in every permission mode without asking. The second, run in his project, empties `dist`, which isn't a system path, so this check doesn't deny it. `Remove-Item` with a target ending in `\*` remains denied in every mode.